A quality assurance lead at a small software shop keeps all of the team's acceptance tests on a hosted testing platform. She uses Claude for everyday work and wonders whether an AI assistant could look at those tests directly instead of having her copy them into a chat window.

If the platform is Cucumber Studio, the Claude plugin marketplace has an entry for this: Cucumber Studio MCP. It is a server built on the Model Context Protocol (MCP), and its job is to integrate with the Cucumber Studio API so that LLMs get access to Cucumber Studio's testing platform. The listing summarizes it as an "MCP server for Cucumber Studio API integration - access test scenarios, action words, and execution data". Its marketplace page has an "Add to Claude" link, which opens in a new tab.